**Q: I remember that the timeout on a Claude Code mod's HTTP fetch tops out at ten minutes. Do I have that right, and what else changed for HTTP?**

You have it right. Claude Code 2.1.333 added `timeoutMs` to `$.http.fetch`, and it goes up to ten minutes. The same call gained two other things in that release: `{ base64 }` request bodies and the `redirect: "manual"` option.

There is also a new call, `$.http.stream`, which lets a mod read a response body as it arrives. All of these belong to the `$` APIs that Claude Code offers to mods, the plugin code that hooks its events.